A professional resume, one page in length and saved as a Word `.docx` file, is the end product of a Claude Agent SDK example that researches a person on the web. Someone looking for a sample agent that outputs a Word document of this kind will find it under the name Resume Generator in the anthropics/claude-agent-sdk-demos repository.